**I keep going back and forth on which Claude product to open for what. Someone said Anthropic's startup playbook compares them by stage. Is that right?**

Yes. Anthropic's "The founder's playbook: Building an AI-native startup," published May 14, 2026, includes a product matrix for this decision. The matrix covers three products: Chat, Claude Cowork, and Claude Code. It addresses both when to use each one and how to use it, across each stage of the startup journey. The playbook divides that journey into four core stages, which are Idea, MVP, Launch, and Scale, so the product guidance follows a company from its first idea through to scaling.